# How to continue a refused Claude response with fallback credit

Fallback credit (beta, header `fallback-credit-2026-07-01`) lets a fallback model pick up a Messages API response that another Claude model refused partway through. The refusal supplies a token in `stop_details.fallback_credit_token`, and the retry passes it in the `fallback_credit_token` request field.

**1. Read `stop_details.fallback_has_prefill_claim`.** A value of `true` means that the retry can continue the refused response. Resending the unchanged request redeems the token too, except when server or MCP tools ran before the refusal. Some cloud platforms can omit this field even though the token has a value.

**2. Take the refused `content`.** For a token that can continue the response, `content` contains the model's output and nothing else. The explanation of the refusal is in `stop_details.explanation`.

**3. Edit that content in this order.**

1. Remove every client `tool_use` block that lacks a `tool_result`.
2. Remove a `fallback` block left by an earlier server-side fallback. If you want to keep the block where it is, send a `server-side-fallback` beta, which the block needs.
3. When the final block is `text`, strip the whitespace from its end.

**4. Leave earlier turns as they were.** Any `thinking`, `redacted_thinking` or `connector_text` blocks from previous turns stay in `messages`. The API handles them.

**5. Add the edited content as an assistant message and send the retry.**

Whether thinking continues depends on where the output stopped. If the partial output ended with a server or MCP tool result, thinking stays on for the continued response. In every other case, the fallback model resumes the text directly.